**`/server-card` and `/.well-known/ai-catalog.json`**

`<mcp-url>/server-card` is the location where a Model Context Protocol (MCP) server publishes its Server Card, the static JSON document that describes how to connect to a remote server. The path is formed by adding `/server-card` to the server's MCP URL. `/.well-known/ai-catalog.json` works at the level of a domain: it is the location of an AI Catalog, in which a domain can list several cards.